When an MCP server should identify an agent by a signed token instead of a vault credential, a self-hosted Claude Managed Agents server can put that token in the request as `Authorization: Bearer <token>`. The server signs a fresh one, a short-lived JWT naming the agent, for each tool listing or tool call. To turn this on, give the agent's MCP server entry an `auth` field beside `type`, `name` and `url`:

```yaml
mcp_servers:
  - type: url
    name: tickets
    url: https://mcp-gateway.example.com/tickets
    auth:
      type: agent_token
      audience: https://mcp-gateway.example.com
```